**Opening a web-hosted PDF in the viewer**

For a document hosted on bioRxiv, Zenodo, OSF or a similar site, the link that Claude should use is the one pointing at the PDF itself over HTTPS. The landing page that describes the document is the wrong address to supply. Those three sites are examples, not a closed list, because any direct HTTPS PDF URL counts as a supported source. This rule comes from the `view-pdf` skill of the PDF Viewer plugin, kept in anthropics/knowledge-work-plugins on GitHub.